**Troubleshooting note: singular and plural paths in Zoom Contact Center**

Two pairs of Zoom Contact Center API endpoints differ by a single letter, so their spelling deserves a check when a request is written by hand. The paths below come from the Contact Center reference in the rest-api skill of the partner-built Zoom plugin (anthropics/knowledge-work-plugins), which generates them from the official Zoom API Hub `paths` object.

*Starting versus listing engagements.* A new engagement begins with POST to the singular `/contact_center/engagement`, operation ID `Startworkitemengagement`. Listing uses GET on the plural `/contact_center/engagements`, operation ID `listEngagements`.

*Controlling versus polling a recording.* Control goes through the singular segment `recording`, and status polling goes through the plural segment `recordings`:

```
PUT /contact_center/engagements/{engagementId}/recording/{command}
GET /contact_center/engagements/{engagementId}/recordings/status
```

These two also belong to different tags, the groupings that organize the reference. The GET request is `EngagementRecordingStatus`, filed under Engagements. The PUT request is `engagementRecordingControl`, filed under Call Control even though its path starts with `/contact_center/engagements`.

Call Control contains only three operations in total. Besides recording control, it offers `userControl`, a POST to `/contact_center/users/{userId}/commands` for command control of a user, and `Listuserdevices`, a GET on `/contact_center/users/{userId}/devices` that lists a user's devices. Someone looking for recording control in the Engagements table will therefore not find it there.

If a path is spelled correctly, scopes are the next item to verify, since they are defined per operation and frequently use granular names.